An airline's maintenance-manual assistant runs on Amazon Bedrock today, and a partner's copy will run on Google Cloud next year. The team wants every answer to point to the manual passage behind it, and worries about building on something that exists in only one place or on one model.

Claude's citations feature, which returns the exact document passages that support each claim, is supported by all active Claude models. It is stable on each of these platforms:

- Claude API
- Amazon Bedrock, including bedrock-runtime
- Claude Platform on AWS
- Claude Models on Google Cloud, both Anthropic managed and Google managed
- Microsoft Foundry

Both of the airline's planned deployments are on that list. To use the feature, the team includes the manuals as documents and sets `citations.enabled=true` on each one.